**Connector file transfer counts in List User Activity**

`connector_file_download_count` is the number of completed connector file downloads by a user into any product, and `connector_file_upload_count` is the number of completed connector file uploads from any product. List User Activity (`GET /v1/organizations/analytics/users`), a beta Claude API endpoint for Claude Enterprise plans with the `read:analytics` scope, returns both. File content that a connector takes or returns inside a tool call does not count, which leaves out the Google Drive, Gmail and Microsoft 365 connectors. A transfer on a day when the user had no other activity is not reported.